**Amazon Bedrock (bedrock-runtime): which APIs get SDK middleware?**

*We call Claude through bedrock-runtime and want a logging interceptor. What's covered?*

The Messages API is covered, with status Available and all models. Anthropic SDK middleware, also called an interceptor, runs your code before a request is sent and after the response is received, so a logger fits.

Four platforms share this support: Amazon Bedrock, Amazon Bedrock (bedrock-runtime), Claude Models on Google Cloud (Google managed), and Microsoft Foundry. On each of them, the Messages API is the only API listed for middleware. Managed Agents support, which is in beta, is listed for three other platforms: the Claude API, Claude Platform on AWS, and Claude Models on Google Cloud (Anthropic managed).